**Summing tokens from Claude Platform traces**

*I plan to add up token numbers from our Claude OpenTelemetry traces. Surely there's nothing special to know?*

There are rules to check first. OpenTelemetry tracing on Claude Platform has its own token counting rules, and it also has content modes, which come with limits. The overview at `https://platform.claude.com/docs/en/manage-claude/opentelemetry.md` covers all of these. On the same page are example traces, and a comparison of what SDK tracing covers versus what API tracing covers; those are the platform's two kinds of tracing. Go through the token counting rules alongside the example traces before you write the aggregation, and confirm the coverage of the tracing kind you use.